**Choosing between the computer use tool and the browser use tool**

Claude Platform has two tools for letting Claude operate software on screen. The computer use tool gives Claude screenshot, mouse and keyboard control of a desktop environment that your application runs. The browser use tool lets Claude navigate, read and interact with webpages in your own browser environment.

*Does the task ever leave the browser?* If it never does, pick the browser use tool, which is the closer fit for work confined to webpages. If Claude has to operate the desktop itself, use computer use.

*Which API are you building on?* Computer use is delivered through the Messages API, as `/v1/messages` requests that include the `computer` toolset or tool. Depending on the model, its status there is either available or beta. Claude Managed Agents does not offer it, so a desktop-control project has to be planned around the Messages API.

*How much do you want to build yourself?* Two starting points exist:

- The Python and TypeScript SDKs include a computer toolset class, in beta, for `computer_toolset_20260801`. You take a partner's driver or write one of your own, and the SDK runs the loop along with the approval callback that you hand to it.
- Anthropic publishes a complete Docker-based reference implementation. It lives in the `computer-use-demo` directory of the `anthropics/claude-quickstarts` repository on GitHub.

For example, a task that only reads and clicks through a website points to the browser use tool, while automated testing of a desktop application points to computer use on the Messages API.